Two rules about Compliance API keys take effect after a company enrolls with a Claude Enterprise organization. Creating keys that work across every organization is open to an owner of the parent organization, and turning a disabled key back on is closed to admins of individual organizations. Both rules belong to Claude's centralized management, which places that parent above the company's organizations.